**From symptoms to habits in a thinking agent**

A 400 error after returning tool results can mean that the loop edited or rebuilt Claude's thinking blocks, and the cure is to pass each response back in full. Code that breaks when a response has no thinking block has assumed too much, and should inspect each block's type. Rewriting past messages disturbs what the thinking blocks are tied to, so the history should only grow. Together these make up the three habits of every Claude API agent with thinking: type-based reading, whole responses and an add-only `messages` history.